**For the changelog entries Claude writes, my instruction is "keep them tidy and uniform." A teammate says to show it one instead. Who's right?**

Your teammate. Giving Claude examples of the output you want is more effective than abstract instructions when the goal is consistent output. "Tidy and uniform" names a quality without showing a structure, while a sample puts the structure on the page. This prompting technique is called constraining with examples.

A changelog prompt could include:

```text
Output following this example format:

<change>
  <area>Billing</area>
  <summary>A 20-word summary.</summary>
  <details>- Bullet points</details>
</change>
```

One caveat applies: if what you need is JSON that follows a schema, use the structured outputs feature instead, unless you need more flexibility than a schema allows.